**Preparing a picture that contains important text for Claude**

Suppose an application needs a model to read the wording in a photographed form. Three checks come first: the photo is sharp, the lettering is large enough to read, and the surrounding visual context survives any crop. Blur and pixelation work against good results, and so does tiny print. Cutting out essential parts of the picture just to magnify the text is discouraged as well. These checks are the image quality guidance for vision on the Claude API, and they apply to all models, such as Claude Sonnet 5.6 and Claude Haiku 5.5.